**From a file on disk to the `data` string**

A base64 image block in a Claude API request holds its picture as a string in the `data` field, so a photo on disk has to be converted before sending. In Python the Claude Cookbook's image tutorial of March 3, 2024 does it in four steps: open the file as binary, read it, encode the bytes, decode them to text. The calls are `open(path, "rb")`, `.read()`, `base64.b64encode(binary_data)` and `.decode("utf-8")`.

```python
import base64

with open("../images/sunset.jpeg", "rb") as image_file:
    binary_data = image_file.read()

base64_string = base64.b64encode(binary_data).decode("utf-8")
image_block = {
    "type": "image",
    "source": {"type": "base64", "media_type": "image/jpeg", "data": base64_string},
}
```